`delivery` is the field of an event type, returned by `events/list` in the Model Context Protocol (MCP) Events extension, that lists how the type can be delivered. SEP-3415 (created 2026-10-05, for protocol revision `2026-07-28` and later) allows any non-empty subset of `"poll"`, `"push"` and `"webhook"`, and makes none of them mandatory.

```jsonc
"name": "incident.created",
"delivery": ["webhook", "push", "poll"]
```

If a client can use none of the modes listed, it cannot subscribe to that event type.